A platform engineer runs Claude Code's self-hosted runner, which executes sessions on his company's own machines. Some jobs depend on the `--nested-model-access` flag, and his organization uses server-managed settings. After he upgraded the runner, those jobs no longer had nested model access even though the flag was still there.

This was a breaking change in Claude Code 2.1.348 (December 15, 2026). It changed `--nested-model-access` to work as it did in 2.1.346: there is no nested model access under server-managed settings or under Anthropic-managed git.

His setup meets the first condition, so passing the flag does not give those sessions nested model access. Before upgrading other runners, he should check each for server-managed settings and for Anthropic-managed git, and rework jobs that count on nested access wherever either applies.